Deciding where a cash movement belongs is easier with the line items in view. Purchases of property and equipment, purchases of investments, proceeds from sale or maturity of investments, and acquisitions net of cash acquired fall under investing activities. Proceeds from issuance of debt, repayment of debt, proceeds from issuance of common stock, repurchases of common stock, dividends paid and payment of debt issuance costs fall under financing activities. This placement follows the cash flow reference format in `financial-statements`, a skill in the finance plugin of Anthropic's knowledge-work-plugins GitHub repository.